A quality lead preparing for a review meeting wants to know which documents she will hold once a defect has been taken all the way through with Claude.

The `inspection-to-capa` skill in Claude for Manufacturing produces seven outputs:

- the nonconformance report (NCR) in the plant's controlled template
- the containment plan, ordered by urgency
- the recurrence finding, with whether the previous fix held
- the ranked candidate causes with their discriminating tests
- the drafted 8D, the eight-discipline report
- the evidence appendix
- the redacted customer pack

The set follows the chain from the written finding to the version a customer may see. The last item is subject to an approval gate: nothing customer-facing leaves until the redaction diff has been reviewed.